A craft brewery's label-copy generator builds each request with a function that chooses beta headers by looking at the model name. First attempts go to `claude-sonnet-5-5`; after a refusal, the function runs again for the backup model, and the discount keeps going missing.

Fallback credit, in beta on Claude Platform, redeems a refusal's `fallback_credit_token` only when the retry sends the same betas as the refused request. A different model is no reason to add or drop one. The retry should copy the header list from the first request.

The `server-side-fallback` and `fallback-credit` betas are exempt from matching: a request with `fallback-credit-2026-06-01` can be retried with `fallback-credit-2026-07-01`. The retry still needs one of them. `fast-mode-2026-02-01` and `thinking-binding-controls-2026-08-01` are also exempt on certain platforms only. A mismatch in any other beta shows up as the reason `body_mismatch`, or as a 400 error in `strict` mode.